Priya teaches an introductory marketing module and is rewriting her syllabus. She believes students should learn to work with AI in depth, but her only activity so far is a one-off worksheet finished in a single sitting.

The Description-Discernment loop lesson in Claude Academy's Teaching AI Fluency course offers three strategies for teaching cognitive environment building, that is, creating contexts where humans and AI work together effectively:

1. Design assignments that require multiple interactions with AI over time.
2. Share your own AI collaboration process as the instructor.
3. Encourage students to document the evolution of their interactions.

Applied to her module, Priya could replace the worksheet with a campaign brief developed over several weeks. She could show the class how she worked with AI on a lecture plan, and have students keep a record of how their exchanges changed.